**`tracer_provider:` and `content_mode:` sit at different depths**

`tracer_provider:` and `content_mode:` both belong to the OpenTelemetry settings of the Anthropic Ruby SDK, yet they are not siblings. `tracer_provider:` is written directly in the `open_telemetry:` hash passed to `Anthropic::Client.new`. `content_mode:` is written inside a second hash, the value of `traces:`. The two top-level keys here are therefore `tracer_provider:` and `traces:`.

```ruby
client = Anthropic::Client.new(
  open_telemetry: {
    tracer_provider: OpenTelemetry.tracer_provider,
    traces: {content_mode: :content}
  }
)
```